Creating, updating, deleting, duplicating and getting invoices each have a tool name under the `qbo_sales_` prefix: `qbo_sales_create_invoice`, `qbo_sales_update_invoice`, `qbo_sales_delete_invoice`, `qbo_sales_duplicate_invoice` and `qbo_sales_get_invoices`. Customers fall under a separate prefix, `qbo_contact_`, with `qbo_contact_create_customer` and `qbo_contact_search_customer`. This set of seven appears in the tool list of the "[Retiring] Intuit QuickBooks" connector for Claude, which will be removed from the directory on Dec 22, 2026.